CLI sign-in means running `ant auth login` with the `ant` command-line tool and completing the sign-in in the browser that opens. On Claude Platform it is the recommended choice for local development. A developer can weigh it against three alternatives: Workload Identity Federation, App Attest and API keys. The platform's Authentication documentation compares all four. Workload Identity Federation, for example, is the method to set up when code runs in CI or on a server with an identity provider.

```bash
ant auth login
```